**Am I locked into the servers listed in `.mcp.json` if I use Anthropic's design plugin from knowledge-work-plugins?**

No. The design plugin's CONNECTORS.md file describes plugins as "tool-agnostic", meaning that they describe workflows in terms of categories, such as design tool, project tracker and user feedback, instead of specific products. The `.mcp.json` file pre-configures specific MCP servers, the connectors that link the plugin to outside tools, but any MCP server in the same category works. A workflow that calls for a project tracker, for example, can use a tracker that `.mcp.json` does not list, provided that the tracker has an MCP server.